`claude plugin eval` is a command that Claude Code, Anthropic's agentic coding tool, added in version 2.1.269. It takes a plugin's eval suite and runs it against Claude Code. The results are scored and reproducible, and they come in two forms: JSON and an HTML report. The command's options are described in its built-in help:

```bash
claude plugin eval --help
```